Corporate secretaries and others who support a board describe that work to Anthropic's corporate-legal plugin (claude-for-legal repository) in about 3–4 minutes. Claude asks for their formal title, who sits on the board and which committees exist, whether materials run through Boardvantage, Diligent, BoardEffect or something else, when meetings fall, how minutes are handled, and when written consents may replace meetings. Annual items such as director elections, auditor ratification, equity plan approvals, say-on-pay for public companies and board self-assessment are recorded too. The answers go under `## Board & Secretary` in the config. This is Part 2B of the cold-start-interview skill, run only when selected.